`gsc-api-completeness-reconciliation` is a skill in the Claude marketplace plugin GSC (Search Console) Optimizer - Automations.app. It reconciles four views of Google Search Console data: chart totals, aggregate API requests, dimensional rows and CSV exports. The listing says that it does so without confusing privacy omissions, row caps, aggregation or sampling, and it recommends the skill for occasions when counts disagree.